Berth assignments at a marina go through an agent, and this afternoon it stopped partway through moving a yacht to another dock. The last thing it did was call the marina's own reassignment function.

That function is a custom tool in a Claude Managed Agents (beta) session on a self-hosted sandbox, and the session is `idle` with the stop reason `requires_action`. When a custom tool call never returns, that state has two explanations:

1. The call is waiting for the developer's tool confirmation.
2. No worker or client serves that custom tool.

The developer checks for an unanswered confirmation and provides it if there is one. Otherwise she makes a worker or client serve the tool. The same status with no error event, shortly after a worker claims the session, points elsewhere: the worker failed to mount a memory store.